**I'm new to writing Agent Skills. Mine edits Word files, and most requests are simple, but a few need tracked changes. Where do the tracked-change instructions go?**

Put them in their own file and link to it. This is the "conditional details" pattern: `SKILL.md`, the Skill's main file, shows the basic content directly and points to advanced content stored elsewhere. A DOCX Skill might read:

```markdown
# DOCX Processing

## Creating documents

Use docx-js for new documents. See [DOCX-JS.md](DOCX-JS.md).

## Editing documents

For simple edits, modify the XML directly.

**For tracked changes**: See [REDLINING.md](REDLINING.md)
**For OOXML details**: See [OOXML.md](OOXML.md)
```

The inline instruction to modify the XML covers simple edits. Claude opens `REDLINING.md` or `OOXML.md` only when the user needs tracked changes or OOXML details.